Firefox Control, the Claude marketplace extension that gives AI assistants access to Mozilla Firefox through a local MCP (Model Context Protocol) connection, does not work by itself. It requires a separate Firefox add-on component. That add-on is available at https://addons.mozilla.org/en-US/firefox/addon/browser-control-mcp/, and its listing tells users to begin by installing it.